Nobody at the bike-share operator can prove that the misconfigured file server was ever browsed, but it held a copy of the deployment folder behind Claude's link to the fleet database. The developer needs to know whether "possibly seen" is serious enough to act on.

For a Claude Enterprise MCP tunnel, a possible exposure is enough. The compromise response, which shuts the tunnel down and replaces it, applies when any of these could have been exposed:

- Both a connect token and a setup token
- The private key of the certificate authority (CA) or of the server certificate
- The `mcp-tunnel` Secret or the `data/` directory, either of which can hold that key

If the copied folder included `data/`, the team responds to a compromise. When no compromise case applies at all, the leaked-token response is the procedure to use.